**My habit is to catch errors and dump the message straight to the log. Any reason not to do that with structured outputs in the Claude Java SDK?**

There is one case to watch. With structured outputs, the Claude Java SDK converts Claude's JSON response into an instance of your Java class. When an error occurs during that conversion, the error message contains the JSON response itself.

The SDK includes it to help you diagnose the failure, since you can see the JSON that couldn't be converted. It also means that logging the message writes the response content to your log. If the response might hold sensitive information, avoid logging it directly, or redact the sensitive details from the error message first.